The brand-voice-enforcement skill in Tribe AI's Brand Voice plugin for Claude Cowork hands some work to two agents. Complex or long-form content is delegated to the content-generation agent, which is defined in `agents/content-generation.md`. High-stakes content is delegated for validation to the quality-assurance agent, defined in `agents/quality-assurance.md`. Both delegation rules appear in the content generation step of the skill's workflow for applying brand guidelines.